**I'm assuming that once Claude is connected to Hive it gets its own login and can see the whole workspace, whatever my role is. Is that how it works?**

No. According to the Hive plugin's listing in the Claude marketplace, the plugin authenticates through your own Hive account and respects the workspace permissions that already exist. The listing's wording is: "Hive respects your existing workspace permissions and authenticates through your Hive account." On that description, the permissions you already hold in the Hive workspace are the ones that apply when Claude finds or updates projects, approvals, timesheets, CRM records or other items through the plugin. Connecting Claude is done under your Hive identity.